**Q: How do I delete a Claude Tag bundle with the Anthropic TypeScript SDK? I've been hunting for the method and can't find it.**

There is no `delete` method on the beta resource `client.beta.organization.claudeTag.bundles`. It has four methods:

- `create({ ...params })` sends POST /v1/organizations/claude_tag/bundles.
- `list({ ...params })` sends GET /v1/organizations/claude_tag/bundles.
- `retrieve(bundleID, { ...params })` sends GET /v1/organizations/claude_tag/bundles/{bundle_id}.
- `update(bundleID, { ...params })` sends POST /v1/organizations/claude_tag/bundles/{bundle_id}.

`create`, `retrieve` and `update` each return `BetaClaudeTagBundle`, and `list` returns `BetaClaudeTagBundlesPageCursor`. To change an existing bundle, pass its ID and your request parameters to `update`:

```ts
const bundle = await client.beta.organization.claudeTag.bundles.update(
  bundleID,
  { ...params },
);
```